**The warning attached to Delete Plugin**

Delete Plugin (`DELETE /v1/organizations/plugins/{plugin_id}`) in the Claude platform's beta organization Plugins API carries a caution in its documentation: "Do not delete a Plugin only because your pipeline did not create it: a member or an administrator might have added it in claude.ai." The endpoint deletes a Plugin and every version it holds permanently, and it works on both organization-owned and member-owned Plugins.